**Q: Once my effort-changing system message has done its job, I figured I could strip it out of the history to keep things tidy. Any harm in that?**

There can be, so leave it where it is. With per-message effort, the beta Claude API feature that changes the effort level through an empty system message, you append that message after everything you have already sent. On later requests, you send it again in the same position.

The reason concerns models with preserved thinking. On those models, removing the message invalidates the thinking blocks that come after it. Moving it has the same effect, and so does inserting it at an earlier point in the history. How the API then handles the invalidated blocks is covered under the `prefix_mismatch_behavior` setting.